**Unpinned variables flow into Claude Code's later child processes**

Bash, MCP servers, `$.process.run` processes and a person's own hooks all start from the session environment as written, so they inherit whatever a person's plugin changed before they launched. Such a plugin is free to write a variable when two things hold: the organization's managed settings do not set it in `env`, and it is not on the list of pinned names. Variables of that kind lie beyond the built-in `sec-default` mod, which protects only the managed and listed ones.